**Reading an organization's Compliance Settings in the Claude API**

To find out how an organization's Compliance Settings currently stand, send a GET request to the `compliance_settings` path under `/v1/organizations` in the Claude API.

```
GET /v1/organizations/compliance_settings
```

The API reference describes the purpose of this request as "Retrieve your organization's Compliance Settings." The operation's name in that reference is Get Compliance Settings.